**Q: Does it matter how the grader words its feedback in Claude Managed Agents Outcomes?**

It matters a great deal, because the grader's explanation is the writer agent's only signal. In Outcomes, part of the Managed Agents beta, a grader agent checks each draft against your rubric, and when a criterion fails its explanation goes straight back to the writer for the next revision. The rubric should therefore mandate the feedback format. Ask for a one-line scoreboard first, then one bullet per failure that says what's wrong and what to do. For a research brief, a bullet could say that a press release was cited where a 10-K was required and that the writer should cite the filing on sec.gov.